Nothing in the Claude Ruby SDK's beta tool runner hands tool results to the caller through a dedicated hook. A program that wants to transform them works on the conversation the runner keeps for itself. Once a step has finished and its results have been appended, they can be altered only until the following request goes out to Claude. The step is `runner.next_message`, and the results sit at the end of `runner.params[:messages]`:

```ruby
loop do
  message = runner.next_message
  break unless message

  tool_results_message = runner.params[:messages].last
  # modify tool results here

  break if message.stop_reason != :tool_use
end
```